A beekeeping-supply shop's developer is cleaning up the headers of three instruction files written for Claude. One summary is wrapped in `<usage>` tags out of prompting habit, one is blank, and one file carries a 90-character title.

These headers are the YAML frontmatter of `SKILL.md`, the file every Agent Skill requires, and all three break a field requirement:

* `name` has a maximum of 64 characters, so the 90-character title must shrink.
* `description` must be non-empty and has a maximum of 1,024 characters, so the blank one needs text.
* Neither `name` nor `description` can contain XML tags, so `<usage>` has to go.

A compliant header looks like this:

```markdown
---
name: hive-kit-advisor
description: Recommends starter hive kits by climate and yard size. Use when a customer asks which kit to buy.
---
```